Priya leads a platform team at a logistics company. This week Claude Code began working on repositories from a GitHub account that she didn't know was connected, and she wants to see when that connection was made.

The Claude Compliance API activity feed records it as a `github_app_installation_linked` activity (object `GitHubAppInstallationLinked`). The activity means that an installation of the Claude GitHub App or the Claude Approvals GitHub App was linked to the organization. An installation is a GitHub organization or user account where the App is installed. Once it is linked, the organization's Claude Code features can act on that account's repositories through it.

```
GET /v1/compliance/activities?activity_types[]=github_app_installation_linked
```

Priya reads `created_at` and `actor` on each result, and she keeps paging until `has_more` is `false`.